**Only twenty rows come back**

A retail chain on Claude Enterprise has thousands of staff taking Claude Academy courses, but the first export by Hamid, a backend developer, holds just 20 records.

The Claude API's List Academy Enrollments endpoint returns results in pages. The `limit` query parameter sets the page size; it defaults to `20` and accepts `1` to `1000`. Each response also has `next_page`, which is a string token or null. Hamid passes the token as the `page` query parameter (1 to 1024 characters) on the following request, and repeats while he receives a token:

```bash
curl "https://api.anthropic.com/v1/organizations/academy/enrollments?limit=1000&page=$NEXT_PAGE" \
    -H 'anthropic-version: 2026-10-21' \
    -H "Authorization: Bearer $ANTHROPIC_API_KEY"
```

The first request omits `page`. The key is an Admin API key with the `read:academy` scope. Claude Platform (Claude Console) organizations and organizations with HIPAA readiness enabled have no access to this Claude Enterprise endpoint.